**Does `form-action` need updating when the Claude button posts to my own server?**

*The form targets a route on our domain, so I figured our Content Security Policy was already fine.*

It needs one addition. With Claude Platform OAuth (beta), the route behind your Claude button redirects to `https://auth.claude.com`. So when the button is a `<button type="submit" class="claude-button">` in a form, and your policy has a `form-action` directive, list that origin in the directive. For example:

```
form-action 'self' https://auth.claude.com
```

The reason is the redirect, not the button's appearance. The logo is inline SVG, so displaying it calls for no Anthropic host in the policy. This step applies to sites whose policy has `form-action`, for either the sign-in or the Linked billing button.